"Claude in Microsoft Foundry: Tool Integrations in Practice" is an on-demand webinar on claude.com. Its starting premise is that a single well-crafted prompt only gets an agent so far, and it shows how to take agents further with the tool integrations available for Claude in Microsoft Foundry hosted on Azure. The session builds workflows from scratch, and it covers the setup choices that matter most and how to get them right from the start.